**I run a small online shop and take payments through Razorpay. If I connect Razorpay to Claude, what sorts of things can I actually ask about?**

The Razorpay plugin for Claude lets you query four core record types through natural conversation: payments, orders, refunds and settlements. Beyond those lookups, its marketplace listing names four more tasks. You can track QR code transactions, monitor payment links, review payout history and generate settlement reconciliation reports. For example, you might ask Claude to show your refunds, then ask it to pull up your payout history in the same conversation. The listing says all of this happens "without leaving your AI workflow."